# Interview question: an agent whose tools change mid-task

**Prompt.** "Your research agent on the Claude Messages API gains and loses tools during a conversation, and some tools run for minutes. It uses async tools and a message thread. What do you check?"

**A strong answer defines the pieces.** An async call gets a running result while it is in progress and a late result afterwards, and Claude can wait with the wait tool. Mid-conversation tool changes, a beta feature, add a tool with a `tool_addition` block and withdraw one with a `tool_removal` block.

**It confirms what works.** A custom tool defined by `tool_addition` can have async calls. Withdrawing a tool doesn't strand its calls, because they still accept late results after the `tool_removal` block.

**It protects the wait tool.** Whenever a request has a running result or a late result, the wait tool must be available after the last message. If not, the request returns a 400 error.

**It spots the conflict with threads.** On a thread, expect a 404 error with the code `thread_not_found` for a running or late result of a tool that `tool_addition` defined. Expect it too for either kind of result after a response with an unfinished server tool call, MCP connector call, or run of Claude's code.

**It questions the thread itself.** Threads are short-lived, and a call that runs for minutes can outlive one, so the request with its late result returns a 404 error. When most late results would meet that fate, send the conversation without `thread`. Do the same if a call is still running at a `compaction` block.